The cold-start-interview skill of the corporate-legal plugin, in Anthropic's claude-for-legal repository, sets a strict rule for probing integrations. Claude is to report ✓ only if an MCP tool call to the connector actually succeeded. A connector that is configured but untested gets ⚪, together with a one-line how-to for confirming it. The skill forbids reporting ✓ on the basis of `.mcp.json` declarations alone, saying that this "misleads users into thinking something is wired up when it isn't."